**Q: Do I need to pay to get Claude working in my browser? And does it only live in that Chrome panel?**

Claude in Chrome is available on paid plans, namely Pro, Max, Ultra, Team, and Enterprise. If you subscribe to any of those five, your plan includes access.

It also isn't limited to the panel. You can use Claude in Chrome in three places: the Chrome side panel, Claude Cowork, and Claude Code. One condition applies to Enterprise plans. The side panel runs as a Claude Cowork session, and on Enterprise that requires an owner to enable Claude in Chrome and Cowork in the cloud. Until the owner does so, the side panel uses the classic experience.